Some capabilities can't be supplied to Claude through prompt text alone. Claude, however, works inside a virtual machine with filesystem access, so guidance can be stored as files: written instructions, code that can be executed, and material to look things up in. Gather those files in one directory, arrange them the way a new colleague's onboarding guide would be arranged, and the result is what Claude Platform calls an Agent Skill.